**Q: Whose job is it to decide that a remote MCP server is safe to use with the Claude API, mine or Anthropic's?**

Yours. A remote MCP server is a service that gives Claude remote access to tools through the MCP protocol, and the person connecting it is expected to do the vetting. Anthropic's guidance has two parts. First, before you connect through the MCP connector API, go over that server's security practices and its terms. Second, restrict your connections to servers that you trust.

The check applies to each server, so adding three servers means three reviews. It also covers the example servers that Anthropic lists, since those are third-party services that Anthropic does not own, operate or endorse.